**Who should have credentials for the file store?**

*Terse version: prod, staging and a scratch environment for self-hosted Claude Managed Agents. Staging and scratch are restored from prod's database.*

Production only. The file store is the bucket or directory that holds file contents for the Files API (in preview on self-hosted servers), and access to it belongs to a single deployment. Your restored environments are exactly the risk: any server running on a copy of your database, staging being the typical case, can delete your files. Before starting a server on a database copy, confirm that it has no access to the production store.